One cause of every turn failing on a self-hosted Claude Managed Agents server is a mismatch over how replies are delivered: the server makes streamed calls, and its model gateway rejects them. There are two ways out. Either get the gateway to accept streamed calls, or, when it can't be made to, switch streaming off on the server through the `gateway` provider's `streaming` setting.